**I marked the second of four tool results for caching. Where does the cache end?**

*Claude sent four computer actions in one turn, and I put `cache_control` on the second `tool_result`, expecting the breakpoint right there.*

It takes effect after the whole group. Several computer use calls in one turn form a batch, and a prompt caching breakpoint placed on any `tool_use` or `tool_result` block of a batch applies at the end of that batch, whichever block carries it.

The tool definition has its own rule. For the computer use toolset on the Claude API, `cache_control` there is entry only, meaning it sits on the `computer_toolset_20260801` entry itself:

```json
{
  "type": "computer_toolset_20260801",
  "cache_control": { "type": "ephemeral" }
}
```